`local-agent-mode-sessions/.../cowork_plugins/` stores plugins for Claude Desktop on third-party (3P), both the ones a user installs and the ones the organization provisions. The folder is in the application-data directory and is created on the first plugin install. In Claude Desktop 20.10192.0 or later, it also keeps up to 20 earlier versions of each plugin that the user uploaded.